**Q: Our Claude Tag routine stopped running after we shared the channel with a partner. Claude also won't search Slack from there anymore. Are those related?**

Both follow from the channel becoming a Slack Connect channel, one shared with another company. Routines set up in a channel before it was shared don't run there, and Claude Tag won't set up new ones in it.

Several other abilities are off in a Slack Connect channel as well. Claude doesn't search your workspace, look up people or channels, read other channels, or publish artifacts, the web pages hosted on claude.ai. Switching **How should Claude work in channels with guests** from **Channel only** to **Full access** won't restore them, since access in these channels is capped at channel-only.